Marta runs Claude Code in auto mode while she refactors a payments service, and one kind of action worries her: a force-push to the shared main branch. Late at night she might type an impatient request for exactly that, and she wants it stopped even then.

In auto mode, a classifier evaluates the actions Claude wants to take. Claude Code 2.1.136, released May 8, 2026, added `settings.autoMode.hard_deny` for classifier rules that block unconditionally. A rule placed there blocks the action regardless of user intent, so Marta's own request would not unlock it. It also applies regardless of allow exceptions, so an exception she wrote for other work would not override it. She confirms with `claude --version` that her installation is 2.1.136 or later, then puts the force-push rule in `settings.autoMode.hard_deny`.